**The Claude Tag weekly status digest is a draft**

The weekly status digest from Claude Tag is a summary of the team's week that Claude posts in the team's channel on a schedule, through a routine. It goes up as a draft. Anyone on the team can reply to the post to correct it, and this review happens before the project lead forwards the status on. Claude does the gathering and posting, while the forwarding stays with the project lead.